HTTP status `400` with the error code missing has a specific meaning when Terraform is removing a Claude Tag channel: the channel carries a setting that stops the API from removing it. Applying `enabled = false` makes no difference here, unlike with `slack_channel_enabled`. The way out has two parts. Stop managing the channel in Terraform, with a `removed` block or with `terraform state rm` before deleting the resource block. Then ask an organization owner to remove the channel in claude.ai. The Claude Tag API is in beta, for Claude Enterprise organizations only.